HubSpot has a listing in the Claude marketplace, at claude.com/marketplace/plugins/hubspot, for an integration that brings HubSpot customer context into Claude. The listing carries the tagline "CRM context for every answer, insight, and action." CRM stands for customer relationship management, the kind of system that holds records such as contacts, companies, deals and tickets. The page offers an "Add to Claude" link for the integration.